**Q: I get pulled into calls constantly. Can I stop halfway through setting up the litigation-legal plugin without losing my answers?**

You can. During the cold-start interview of the litigation-legal plugin (anthropics/claude-for-legal), say "pause", "stop" or "let me come back to this". The cold-start-interview skill then has Claude write a partial configuration with this comment at the top:

```
<!-- SETUP PAUSED AT: [section name] — run /litigation-legal:cold-start-interview to resume -->
```

Unanswered fields get `[PENDING]` markers. These are distinct from `[PLACEHOLDER]`, which marks something you deliberately chose to skip. The skill also tells Claude to mention the pause option up front, at the start of the interview.